An insurance-brochure archive tool answered its agent's tool requests from a handler tied to `requires_action`, the idle status that means a thread is waiting on the client. The team then turned on dynamic workflows in Claude Managed Agents (beta), where a workflow run handles work with many pieces, such as hundreds of documents. Now the handler's trigger needs another look.

Threads in a workflow run cross-post their calls to the primary thread, and the client should answer those as each event arrives, without waiting for a `requires_action` idle. Async tools follow the same timing: answer each call at its own event, not from an idle.

Move the reply into the session stream loop, at the tool-use event. Send `user.tool_confirmation` with `tool_use_id` for an approval, or `user.custom_tool_result` with `custom_tool_use_id` for a custom tool's output. The server routes by that ID.